**Which Anthropic skill handles slide files**

When a user says "deck," "slides" or "presentation," or names a `.pptx` or `.potx` file, one Anthropic skill is written to trigger, whatever the content is destined for later. Text extracted from a deck for an email or summary still counts. So do building new decks, updating old ones, merging or splitting slide files, and handling `.potx` templates, layouts, speaker notes and comments. The file may be the input, the output or both. These trigger rules come from the description of the `pptx` skill, found at `skills/pptx/SKILL.md` in the anthropics/skills repository on GitHub.